A team building a contract-drafting tool on Claude Platform wants to control the encryption key for its workspace. A developer suggests attaching one on Friday as an experiment and detaching it on Monday if something breaks.

The feature is a customer-managed key, and the experiment won't work as planned. Attaching a key is permanent, and it turns off some features. This applies when planning Enterprise Frontier Safeguards (EFS, in beta), and a workspace that stays on Anthropic-managed storage can also use a customer-managed key on Claude Platform.

Since there is no undo, the checking comes first. The team should look up which features are turned off, compare them with what the drafting tool depends on, and read Anthropic's "Before you attach a key" guidance. On a workspace that already serves traffic, the key takes up to a day to take effect.